# Five mistaken beliefs about Linked billing

Linked billing (beta on the Claude API, part of Claude Platform OAuth) lets a developer's customers pay for a product's Claude usage through their own Claude organization. Each belief below leads to a flawed plan.

**"Any account in my organization can bill a linked customer."** Only the app's operator service account can. This is a non-human account in the developer's Claude organization, and the back end sends customers' requests as that account. A customer's own OAuth access token is treated as that account, but it can bill that one customer and nobody else.

**"Once a customer links, they pay for everything."** The payer is chosen on each request, so a developer can charge part of a customer's usage to the customer and cover the remainder. One exception applies: a developer whose organization Anthropic has limited to billing customers can't pay for requests itself.

**"Customers are charged at my rates."** Requests marked as customer-paid are billed by Anthropic to the customer's organization at the customer's own rates, and the developer's organization isn't charged for them. The Linked Billing Beta Terms describe how customers are charged.

**"Any developer can offer it, for any audience."** The developer's own organization has to pay Anthropic directly, by prepaid credits or invoiced billing. The feature also suits products whose users are mostly Claude Platform customers who already have a Claude organization.

**"The interface is settled."** Claude Platform OAuth is a Beta Service. As prerelease software, its endpoints, parameters, and behavior can change during the beta, and it might not be suitable for production use. It comes under the developer's agreement with Anthropic (the Commercial Terms of Service, for example) and the Service Specific Terms.